Noel, a marketing analyst, already has automations in Zapier, which Zapier calls Zaps, and wants to see which tools Claude has for creating and managing this kind of multi-step work, including anything for unfinished versions.

The Zapier connector for Claude lists eight workflow tools:

```
create_workflow
get_workflow
list_workflows
update_workflow
enable_workflow
disable_workflow
run_workflow
import_zap_to_workflow
```

It also lists four draft tools:

```
create_workflow_draft
update_workflow_draft
run_workflow_draft
publish_workflow_draft
```

The name that mentions Noel's existing Zaps is `import_zap_to_workflow`. Drafts have their own tools named for creating, updating, running and publishing, separate from the tools named for enabling and disabling a workflow. The listing says Claude builds and tests an automation and turns it on when the user approves.